Claude's plugin and skill ecosystem is described by Anthropic as open protocols, on the reasoning that every legal organization works differently and no single set of plugins can cover every practice. When Anthropic announced its legal industry release, early contributors including Box, Legal Quants, Lawve AI, and Thomson Reuters had already shipped skills, plugins, and style conventions of their own. Any partner can submit connectors and skills through the Directory. Builders can also explore community-maintained skills via Legal Quants and Lawvable.